**Receiving partial message events from `query()`**

Partial message events are opt-in in the TypeScript Agent SDK. A `query()` call made with default options leaves them out of its message stream, since the flag that controls them starts as `false`. An application that wants these events has to turn on one boolean in the options object it hands to `query()`, and that boolean is named `includePartialMessages`.

```typescript
const options = { includePartialMessages: true };
```